Henrike manages IT for a logistics firm that is an Anthropic enterprise customer, and a colleague on the development team builds tools with Anthropic's API. During a planning meeting, someone asked who would hear first if a government wanted data about the company's use of Claude.

Anthropic's policy on government requests for user information speaks to this case. When data is sought on an API customer or an enterprise customer, Anthropic will generally ask the requester to contact that customer in the first instance. In practice, Anthropic's usual first step would be to point the agency toward Henrike's firm. The word "generally" means this is the typical approach, not a guarantee in every case. It forms part of Anthropic's broader commitment to notify users of requests unless legally prohibited or a rare exception applies, such as a child at risk of harm or an emergency.